Remote repair and remote tampering come from the same IP allowlist (beta) option. It lets a Claude Platform admin or a Claude Enterprise owner correct the list of trusted ranges wherever they are, and it would let an attacker with a compromised admin or owner session edit that list from afar. Anthropic recommends selecting it to avoid lockout. In claude.ai it reads **Allow owners to access this settings page from any IP address**, and in the Claude Console, **Allow admins to access this settings page from any IP address**.